**Provisioning a tunnel and its certificates in one step**

Getting MCP Tunnels (private beta) running involves creating the tunnel through the Tunnels API, producing a CA and server certificate, registering that CA, and saving the results. A single subcommand, `setup init`, does all of that. It belongs to the setup binary, which Compose users invoke in the gateway container with `docker compose run --rm setup <subcommand>`. Kubernetes deployments run the same binary as a Helm hook and a CronJob.